**Approval records and value lists leave choice and timing open**

Approval records and value lists, enforced in application code, are checks that tool output can't get past in a Claude async tools application on the Messages API. They don't settle everything. Tool output can still change which approved step Claude takes, which listed value it uses, and when. Practices such as treating output as untrusted, labeling its origin and escaping angle brackets lower that remaining risk without removing it.